**Q: I keep seeing "legal-builder-hub" next to Anthropic's other legal plugins. What does it actually do?**

The Legal Builder Hub plugin (`legal-builder-hub`), part of Anthropic's claude-for-legal GitHub repository, is where you discover and install community-written legal skills. It browses GitHub registries of skills, such as `lpm-skills`, installs the ones you choose, and handles updates to them. It also surfaces related community skills while you are working inside your other legal plugins. The README sums up its role in one line, "This is the app store," and says the intended audience is everyone using the other legal plugins in the repository.